**Priority Tier: what a commitment leaves billable**

A Priority Tier commitment on Claude Platform covers the token cost of requests served under it, with two limits that matter when reading the beta Usage and Cost Analytics API. Web search on those requests is still billed, at the standard rate. Requests that go beyond the committed capacity move to the standard tier, which both serves them and sets their price.